Claude for Intune reaches employees after their organization's IT team finishes setup. At that point employees download the iPhone and iPad app from one of two places, the App Store or their Company Portal, where it is listed as "Claude Intune." They then sign in with Microsoft and with their company's SSO, which stands for single sign-on.